Nine account managers at an advertising agency have asked for the same integration for Claude, and the systems lead, Farida, has decided to say yes. She wonders whether she must switch it on and then answer each of the nine separately.

One call in the beta Claude API does both jobs. It acts on a Connector Request, the organization's request for one directory connector that members have asked for:

```
POST /v1/organizations/connector_requests/{directory_connector_id}/approve
```

Approve Connector Request enables the directory connector for the organization and approves every member waiting on it. Farida puts the connector's ID in place of `directory_connector_id` and sends the request once. The path names a connector and not a member, and the approval covers everyone who is waiting, so all nine account managers are approved along with the enabling of the connector.